Grace uses a screen reader and volunteers on a school board. A colleague shared a policy doc in Claude Docs that she can comment on but not edit. She was told the parts of the doc are listed next to the text, yet the button at the start of the toolbar isn't opening anything.

When the list of doc tabs (the doc's own tabs) is shown beside the text, the doc tabs button doesn't open it. The way in is to press Tab from the doc's toolbar. With a screen reader, the list is the "Tabs" landmark.

Grace has shorter routes because her access is limited. In a doc she can only view or comment on, Escape from the text goes straight to the list. If the toolbar has no buttons for her, Tab from the panel's header reaches the list too.